**Q: Our MCP server lives on an internal network. I assumed Claude could only reach it if we opened a port to the internet. Any alternative?**

Opening a port isn't required. MCP tunnels on Claude Platform connect Claude to MCP servers that sit inside your private network. The connection is outbound-only, meaning it goes out from your network, and no inbound ports are open. Your server can stay where it is on the internal network while Claude connects to it through the tunnel. If you had planned a firewall change to accept incoming traffic for this purpose, MCP tunnels are the feature to evaluate in its place.